The initial request is the first of the four steps in Claude tool use, the process through which Claude obtains information from outside its training data. In this step the developer's server sends Claude two things together: a question, and instructions on how to get extra data. For a weather question, those instructions are details on how to retrieve current weather data. When tool use is implemented for Claude with Amazon Bedrock, the code component that belongs to this step is a JSON schema included with the request.